A small nonprofit has put off upgrading its Terraform provider for Anthropic and is still on the first public beta. Their volunteer engineer made an unrelated edit to an agent, applied a plan that mentioned no tools, and then found that a custom tool someone had set by hand to ask first was running without asking.

That is how version 0.1.0 of the Anthropic Terraform provider behaves. Updating an agent resets a custom tool's permission policy that was set outside Terraform to `always_allow`. The reset happens even when the update doesn't touch the tool, and the plan doesn't show it.

Staying on 0.1.0 means any agent update can cause this silently. Version 0.2.0 (2026-12-15) added `permission_policy` to custom tools, so after upgrading the volunteer can write the intended policy, such as `{ always_ask = {} }`, in the configuration.